Claude's Files API, which stores uploaded files for reference in Messages API requests, has a two-part cost model. The management side is free: no charge applies to uploading a file, listing files or deleting a file. The usage side is billed: when a message refers to a stored file through its `file_id`, the content used in that message is charged as input tokens. The charge therefore comes from the Messages API request that uses the file, not from the call that uploaded it.